When building a `messages` array for the Claude API, watch for two combinations: a `user` message containing a `text` block with non-empty `citations`, and an `assistant` message directly containing a `document` block. An application that assembles its own conversation history should remove or restructure such blocks before sending. Either combination triggers a 400 `invalid_request_error` on API version `2026-10-21`.